`Chart.update('none')` is the call that the build-dashboard skill prefers for refreshing a chart after a filter changes. The skill, found in the data plugin of Anthropic's knowledge-work-plugins repository, lists it among its chart performance guidelines and says to use it instead of the plain `Chart.update()` call for filter-triggered updates in its Chart.js dashboards.

```javascript
Chart.update('none')
```